# Choosing an OpenTelemetry setting in the Anthropic C# SDK

The Anthropic C# SDK emits OpenTelemetry spans (timed records of operations) for its Claude API calls. Different tracing goals map to different settings, and one goal has no client setting at all.

**You want traces to record content.** Set the content mode when you construct the client. It sits under `OpenTelemetry`, then `Traces`:

```csharp
AnthropicClient client = new()
{
    OpenTelemetry = new() { Traces = new() { ContentMode = OpenTelemetryContentMode.Content } },
};
```

**One client should produce no spans.** Assign `false` to the same `OpenTelemetry` property. The setting applies to that single client, which suits a noisy background job whose calls would crowd the trace view.

```csharp
AnthropicClient quietClient = new() { OpenTelemetry = false };
```

**The calls of one conversation should share an identifier.** Use `WithOptions` to derive a client whose `OpenTelemetryRequest` carries a `ConversationId`, and then send that conversation's calls through the derived client. Here `parameters` is your message request:

```csharp
var conversation = client.WithOptions(options => options with
{
    OpenTelemetryRequest = new() { ConversationId = "conv_42" },
});
var message = await conversation.Messages.Create(parameters);
```

**You want to decide which tracer provider receives the spans.** A tracer provider is the OpenTelemetry object that listens for spans and exports them. C# has no client option for selecting one. The choice is made on the provider side: any provider built with `.AddSource("com.anthropic.sdk.csharp*")` is sent the SDK's spans.

Keep the two property names apart. `OpenTelemetry` holds the content mode and the off switch, while `OpenTelemetryRequest` holds the conversation ID.